Idle cleanup in self-hosted Claude Managed Agents deletes a session's `/workspace` files once that session has been idle for a set time. The feature becomes a risk during a rollback, which is the return from a newly installed release to the one that ran before it. In two situations it can delete files that you still need: when the deployment runs release 0.17.x or earlier, and after any restore of a database backup.